A DevOps contractor has a Linux VM ready for the gateway that will sit in front of his client's Claude Code runners. He still needs the key that the gateway reads, and he isn't sure whether his account can create it or where to look.

The Claude Code self-hosted Agent Proxy, in public beta, uses an Agent Proxy key. Issuing it takes permission to manage the whole organization, so a contractor without that permission has to ask someone who has it. That person issues the key at **Organization settings > Cloud environments**, at claude.ai/admin-settings/cloud-environments.

Timing matters as well: all of the environment's runners must be updated before its first Agent Proxy key is issued. Once issued, the key is stored only where the proxy reads it.